**Q: I made an API key for the Claude API. Where do I put it? And yesterday's setup seems to have vanished now that I've opened a new terminal.**

Put it in the `ANTHROPIC_API_KEY` environment variable:

```bash
export ANTHROPIC_API_KEY="sk-ant-..."
```

Substitute your real key for the placeholder. The Anthropic SDK and the `ant` CLI both read this variable automatically.

That `export` sets the key for the current shell session only, which explains why a fresh terminal doesn't have it. Run the command again in the new session. Setting the key for every new shell, or on Windows, is covered under API key on the CLI authentication options page.